**Get File Metadata on Claude Platform on AWS**

On Claude Platform on AWS, the Get File Metadata request goes to the regional host `aws-external-anthropic.$AWS_REGION.api.aws`. It is signed with AWS SigV4, the AWS request-signing scheme, using the service name `aws-external-anthropic`. The request also sends the session token in `x-amz-security-token` and the workspace ID in `anthropic-workspace-id`.

```bash
curl https://aws-external-anthropic.$AWS_REGION.api.aws/v1/files/$FILE_ID \
    -H 'anthropic-version: 2026-10-21' \
    --aws-sigv4 "aws:amz:$AWS_REGION:aws-external-anthropic" \
    --user "$AWS_ACCESS_KEY_ID:$AWS_SECRET_ACCESS_KEY" \
    -H "x-amz-security-token: $AWS_SESSION_TOKEN" \
    -H "anthropic-workspace-id: $ANTHROPIC_AWS_WORKSPACE_ID"
```